**New admin here. How do I see who belongs to our organization through the Claude API, and how do I look up just one person?**

Two of the Claude API's beta Organization endpoints read membership. List Users returns the members of the organization, and Get User fetches a single member identified by user ID:

```
GET /v1/organizations/users
GET /v1/organizations/users/{user_id}
```

Call the first when you want the roster. Call the second when you already know whose record you need, replacing `{user_id}` in the path with that member's ID. Both are `GET` requests, and they differ only in whether the path ends with a user ID.